The `/explore-data` skill of Anthropic's Data Analyst plugin, which generates a data profile for a table or uploaded file, treats very large tables differently. According to the skill's tips, profiling queries use sampling by default when a table has 100M+ rows. Exact counts are therefore not the default at that size, and the skill advises users to mention it if they need them.